Priya maintains a customer chat assistant, and every time she edits its prompt she spends an afternoon reading four hundred answers and marking each one right or wrong in a spreadsheet. The answers are open-ended, so string matching cannot score them.

Model-based grading fits her problem. The Claude Cookbook recipe "Building evals" (published March 3, 2024) shows how to have Claude do the grading in place of a person. An eval is a set of test prompts whose outputs are scored, and the recipe points out that grading one by hand on every run becomes annoying fast, especially at realistic sizes of dozens, hundreds or thousands of questions. Priya would send each output to Claude along with a rubric describing a correct answer and collect Claude's verdicts. She should read some graded samples first, because trying it is the only way to learn whether the grader handles her task well.